Mode 1, Initialise, of the `/ip-legal:portfolio` skill in Anthropic's claude-for-legal repository runs when no register exists or when `--rebuild` is given. It has three steps. First it determines where the portfolio data will come from, beginning by reading `~/.claude/plugins/config/claude-for-legal/ip-legal/CLAUDE.md`. Next it computes deadlines for each asset. Finally it writes the register file, `portfolio.yaml`.